Gideon has entered his agency's bootstrap address, which points Claude Desktop at Claude for Government, on a pilot laptop. The app has restarted, and he wants to know which prompts to expect and which one deserves a careful look.

He chooses Sign in with your organization. Claude Desktop shows a pairing code, and he finishes sign-in in his browser. Then he goes back to the app. If it asks him to confirm the account, he checks the email address and selects Continue.

A small window then asks to apply settings. Before he selects Allow, Gideon reads the address that the window lists and confirms that it is on his agency's Claude for Government host. Allow is the right choice only when the address is on that host.